`client.files.upload` in the Python SDK sends a file to Claude's Files API and returns an object whose `id` can be used as an image's `file_id`. The `file` argument is a tuple of filename, file object opened in `"rb"` mode, and media type. Amazon Bedrock and Google-managed Claude Models on Google Cloud do not accept this image source.

```python
client = anthropic.Anthropic()

with open("vision-example.jpg", "rb") as f:
    file_upload = client.files.upload(file=("vision-example.jpg", f, "image/jpeg"))

message = client.messages.create(
    model="claude-opus-5-6",
    max_tokens=1024,
    messages=[
        {
            "role": "user",
            "content": [
                {"type": "image", "source": {"type": "file", "file_id": file_upload.id}},
                {"type": "text", "text": "Describe this image."},
            ],
        }
    ],
)
```